A genealogy app traces one family line backward: each ancestor it confirms decides which record to look up next. Its developer wants a top Claude model to draft a plan and pass the lookups to cheaper models.

That design is an orchestrator, in which a frontier Claude model plans and delegates bulk work to cheaper workers. It buys something only when bulk exists to hand off: many independent pieces, ideally too many for one context window. A family line is one dependent chain, so the app would pay for a plan, a handoff and a merge that a single model gets for free. Work that fits in one context has the same problem. In every such case Anthropic measured, the coordinator's model running alone at lower effort came out ahead. The developer should keep one model on the Claude API and sweep its effort setting downward against the app's eval.